**KoalaFix tool names? How many?**

The KoalaFix connector, a shared team memory listed in the Claude marketplace, has ten tools: `docs_read`, `docs_search`, `open`, `recall`, `remember`, `save`, `settle`, `share`, `verify` and `work`. Two of them, `docs_search` and `docs_read`, deal with KoalaFix's own help pages. The other eight handle the memory and the team's tasks: `recall` asks what the team knows, `remember` records a team note, `verify` checks a fact, `work` tracks tasks, `open` lists open items, `settle` closes them out, `save` keeps a private note and `share` copies a private note to the team.